Which COBOL components get modernized first is a decision for the engineering team, which also sets the target architecture, code standards and integration requirements. AI contributes a suggested order drawn from the risks, dependencies and complexity that its analysis turned up. People keep the decision because they grasp risk tolerance, operational constraints, business priorities and regulatory requirements in a way AI does not. Anthropic lays out this division of labor in the planning phase of its article "COBOL Modernization with AI: Breaking the Cost Barrier."